Sometimes a beta name matches its documentation character for character and the Claude API still rejects the request. Missing access is a possible explanation: correct spelling in the `anthropic-beta` header isn't enough when your organization hasn't got access to the experimental feature that the name enables. The API responds to this situation with the same HTTP status that it uses for an invalid beta name, a `400` error.